**Setup checklist: where a Claude Code customization goes**

This checklist for a team setting up Claude Code draws on Anthropic's article "Steering Claude Code", published June 18, 2026.

- **Side tasks go in `.claude/agents/`.** Write one markdown file per subagent, meaning an isolated assistant for a specific side task. Give it YAML frontmatter with a name and a description. Fields for model and tool access are optional. Whatever you write below the frontmatter serves as that subagent's system prompt.

- **Automatic behavior goes in `settings.json`.** Look through CLAUDE.md, the project instruction file, for lines shaped like "every time X, always do Y". Running prettier after every edit is one example, and posting to Slack on completion is another. If the behavior should happen reliably, the article advised a hook, which is a handler that fires on a lifecycle event. Its reason was that a model choosing to run a formatter is not the same as a formatter that runs automatically.

- **Response style may need no file.** Output styles inject instructions into the system prompt. Anthropic advises looking at the built-in ones before writing and maintaining your own. Proactive, Explanatory and Learning address the most common needs, which are autonomy, teaching mode and collaborative coding, in that order.

- **Organization-wide guardrails go in managed settings.** An administrator deploys these, and a user cannot override them through local config. According to Anthropic, no other method enforces a deterministic guardrail across the whole organization.